**Getting 409 `skill_name_taken` on a plugin version upload in Claude Enterprise. I don't see that skill anywhere in the Plugins API results. Why the conflict?**

The clash is with an organization skill that the Plugins API does not list, which is why you can't find it there. This check applies when the Plugin is in your organization's library marketplace. In that case, Create Plugin Version (`POST /v1/organizations/plugins/{plugin_id}/versions`) refuses any version that adds a skill with the same name as such an organization skill.

The refusal is HTTP 409 with `error_code` set to `skill_name_taken`. To see which skill caused it, read `details.skill_name` in the error, which holds the conflicting name.